**Q: I saw something called TrueGradient Planning Analysis while browsing Claude plugins. What is it?**

TrueGradient Planning Analysis is a plugin listed in the Claude plugin marketplace. Its listing describes it as a set of five skills that make Claude answer demand, supply and inventory questions from final, approved TrueGradient data only. The stated scope covers forecast lookup with uncertainty intervals, measurement of accuracy and bias, ranking by forecast risk, comparison of changes between forecast families, and analysis of supply and inventory. The word "only" matters in that description: when the skills handle a planning question, the answers are meant to come from TrueGradient data that is both final and approved.